A marketing coordinator has two chores today: produce a fresh graphic in her design app, and turn pages of loose planning notes into updates on the team's tracked tickets. The notes and the tickets live in different tools.

Claude Connectors, integrations powered by the Model Context Protocol (MCP), cover both jobs. With the Canva Connector, Claude can generate new designs directly within Canva, using MCP to connect to the tools Canva provides for generating designs on the canvas. With the Notion and Linear Connectors together, Claude can access pages in Notion and use them to update tickets in Linear. In that case MCP carries unstructured context into organized tickets in a separate project management system. Connectors are added in Claude by browsing the available list and clicking to add them.